**Typed built-in tools and open MCP tools in the TypeScript Agent SDK**

The TypeScript Agent SDK gives an application two kinds of tools to reason about. Built-in Claude Code tools have fixed names such as `Bash` or `Agent`. Tools supplied by MCP (Model Context Protocol) servers have dynamic names that follow the pattern `mcp__<server>__<tool>`.

For built-in tools, the SDK publishes output types from `@anthropic-ai/claude-agent-sdk/sdk-tools`. Each one represents the actual response data that its tool returns. The union of these types is `ToolOutputSchemas`. Among its members are the file types (`FileReadOutput`, `FileWriteOutput`, `FileEditOutput`, `NotebookEditOutput`), the search types (`GlobOutput`, `GrepOutput`), the web types (`WebFetchOutput`, `WebSearchOutput`), and `AgentOutput`, `ArtifactOutput`, `AskUserQuestionOutput`, `BashOutput`, `McpOutput`, `MonitorOutput`, `ProjectsOutput`, `TodoWriteOutput` and `WorkflowOutput`. The union also holds families of related types: Cron outputs such as `CronCreateOutput`, Task outputs such as `TaskGetOutput`, plan mode outputs (`EnterPlanModeOutput`, `ExitPlanModeOutput`), worktree outputs (`EnterWorktreeOutput`, `ExitWorktreeOutput`) and MCP resource outputs such as `ReadMcpResourceOutput`.

Arguments to MCP tools are typed far more loosely. Their input type is `McpInput`:

```typescript
type McpInput = {
  [k: string]: unknown;
};
```

This is an open object. Any field name is allowed, and every value is `unknown`. The reason is that each MCP server defines its own parameters, so a single SDK type cannot list them. A developer who needs to know which fields a particular MCP tool accepts looks at that server's own tool schema, because `McpInput` does not carry the answer.